**Getting the exact last activity of a local session**

To learn precisely when a Claude Enterprise session on a user's machine last made a retained Claude API call, retrieve it directly with the Compliance API's `GET /v1/compliance/apps/sessions/local/{session_id}`, or fetch its `/messages`. Either one always reflects the latest retained call exactly. The list endpoint is weaker on this point: when a session is still active at a page boundary or at the top of a `created_at` window, the listed time can briefly trail reality. That is why the list's `updated_at` counts only as a lower bound.